Token usage on a summer camp's registration assistant is higher than expected. Its logs show Claude Sonnet 5.5 (`claude-sonnet-5-5`) writing a fresh checking routine for every camper form and then running it.

The developer can write that check once as `validate_form.py` and ship it inside an Agent Skill, a folder of instructions and optional scripts that Claude uses when relevant. Claude executes the file through bash, and its source never enters the context window. What consumes tokens is the output alone: "Validation passed", or a specific error message. That makes a shipped script far more efficient than having Claude generate equivalent code during the task.

To set it up, mention the script in the Skill's `SKILL.md` and upload the custom Skill through the Skills API. Messages API requests then list its `type` and `skill_id` in `container.skills` and include the code execution tool.